**Have a file ID from a Claude Managed Agents session. cURL command to save it locally? Beta header too?**

Request the file's `/content` path, `GET https://api.anthropic.com/v1/files/$FILE_ID/content`, and write the response to disk with cURL's `-o` option:

```bash
curl "https://api.anthropic.com/v1/files/$FILE_ID/content" \
  -H "x-api-key: $ANTHROPIC_API_KEY" \
  -H "anthropic-version: 2026-10-21" \
  -o downloaded_file.txt
```

The documented download sends no beta header, only `x-api-key` and `anthropic-version: 2026-10-21`. That differs from the step that usually comes before it. Listing a session's files with `GET /v1/files?scope_id=$SESSION_ID`, where `scope_id` holds the session ID, sends those two headers plus `anthropic-beta: managed-agents-2026-04-01`, the Managed Agents beta header.